Renée manages her design agency's Claude organization. Developers there use Claude Code, while account managers work on claude.ai in the browser. She has banned one unreliable plugin repository for the developers and wonders whether a colleague could still add it through claude.ai.

The answer depends on where she sets the ban. The key is `blockedMarketplaces`, a managed-only Claude Code setting that lists plugin marketplace sources to block, with entries like `{ "source": "github", "repo": "untrusted/plugins" }`. Claude Code checks it on marketplace add and on plugin install, update, refresh and auto-update.

If Renée sets the key in the claude.ai admin console, claude.ai applies it too, whenever anyone in her organization adds a marketplace from a git repository on claude.ai. Setting it there therefore covers the account managers' route along with the developers' one.